**Q: Once growth-pulse has crunched its metrics, what's Claude supposed to do with them? Just list them?**

Listing them is not enough. The growth-pulse skill, part of Anthropic's Small Business plugin, computes five views: channel trend, funnel conversion, campaign return, product performance and customer sentiment. It then says that "Five views on their own are still a dashboard," and that the job is to connect them into a story. A connection reads one view against another, for example noticing that customer sentiment is dropping while revenue holds. Claude is told to look for the single sentence that explains the period and to lead with it.